Whether a Workspace has been archived can be read from the results of the Anthropic Terraform provider's `anthropic_workspaces` data source: a Workspace that is not archived has `null` in `archived_at`, while an archived one has an RFC 3339 datetime string there. The moment of creation, also an RFC 3339 datetime string, is in `created_at`. For the color that stands for the Workspace in the Anthropic Console, the attribute is `display_color`, a hex color code.